**Lowering or raising a Managed Agents budget cap, in cents**

Suppose a Claude Managed Agents (beta) session has a $10 cap and has consumed $5 of list cost. Budget amounts are counted in cents, which makes the cap "1000" and $5 equal to "500". The developer can lower the cap to "600" or raise it to "2000", because both exceed what has been consumed. An amount of "500" or less is not valid, since a new cap has to be strictly greater than consumed list cost. The field that carries the replacement cap is `max_list_cost`.